"The contractor's key can't look up plugin IDs, so it can't install anything." That was the reasoning at a veterinary clinic chain that lent an outside developer an Enterprise Admin API key holding only `write:claude_tag`.

The reasoning is wrong. In the Claude Tag API, a beta for Claude Enterprise organizations only, a Bundle gives Claude tools in the Slack channels and workspaces it's attached to, and three scopes govern work on its plugins:

- `read:claude_tag` reads a Bundle's plugin list.
- `write:claude_tag` changes that list.
- `read:plugins` finds the organization's plugin IDs.

Adding a plugin takes the second scope and nothing else. Withholding the two read scopes doesn't block the change, so the clinic chain should limit who holds any key with `write:claude_tag`, including keys that carry no other scope.